**Comparison: Medical History on the Inclusion and Exclusion Sides**

Anthropic's clinical-trial-protocol skill (repository anthropics/healthcare) has Claude write a draft protocol's inclusion criteria in Section 5.1 and its exclusion criteria in Section 5.2. A participant's history is examined on both lists, with different purposes.

**Past treatment.** On the inclusion side, 1-2 criteria state that participants are treatment-naive or that specific prior treatments are required. If prior treatments are allowed, the criteria give washout periods, meaning the time that must pass after the earlier therapy. On the exclusion side, prior therapy rules out people who had the same or a similar intervention, recent chemotherapy, targeted or investigational therapy (washout specified), recent radiation to the target, recent major surgery, or recent immunotherapy or biologics.

**Current treatment.** The concurrent-medication exclusions list the prohibited medications, exclude chronic immunosuppressants with exceptions, and bar concurrent trial enrollment.

**Biology and health status.** Inclusion may carry 0-2 tissue or biomarker criteria, if applicable. These specify archival tissue versus fresh biopsy along with processing requirements, and any required biomarker status such as PD-L1 expression or HER2 status. Exclusion addresses active infections: HIV (or the protocol may treat controlled HIV as acceptable), active hepatitis B or C with testing and controlled status specified, and active systemic infection requiring IV antibiotics. Its comorbidity category adds severe pulmonary disease, active neurological disease such as seizures or recent stroke, active autoimmune disease requiring treatment, and bleeding disorders or coagulopathy.

**Consent and compliance.** Two inclusion criteria require the ability to understand and give written informed consent, and the willingness and ability to comply with procedures and follow-up. The related exclusion, also under comorbidities, is a psychiatric condition that impairs compliance or consent.